An agent loop built around the `computer_20251124` tool needs revision before it can drive Claude Sonnet 5.6. That tool is accepted by Claude Sonnet 5.5 on Amazon Bedrock, so an existing deployment there may still depend on it. Requests that include it fail with a 400 error once the model is Claude Sonnet 5.6. The path forward is to update the loop and move to the toolset that computer use requires on this model, `computer_toolset_20260801`.